A developer at a theater-booking startup is writing a config validator. Each entry describes how Claude signs in to an outside service, and his first draft put the sign-in method at the top level with its settings in a separate block.

The Claude Tag API (beta; Claude Enterprise organizations only) uses a different layout for a Bundle credential. The method goes in `auth.type`, and that type's fields sit next to it inside the same `auth` object. The API can add, update and delete four types: `bearer`, `basic`, `gcp_service_account_key` and `oauth2_jwt_bearer`. The validator can accept those four names.

For a service that uses HTTP Basic authentication, the `auth` object looks like this:

```json
{
  "type": "basic",
  "username": "YOUR_USERNAME",
  "password": "YOUR_PASSWORD"
}
```

`type` names the kind, and `username` and `password` are its siblings.